A Team owner who wants Claude to ask every time before a connector tool changes something can remove users' "Always allow" option for such tools. There are gaps: read-only tools behave as before, edits to a doc in Claude Docs might happen without a prompt, and both scheduled tasks and Automatically approve tasks on a member's computer fall outside the control. For scheduled tasks in the cloud, the fix is to put the tool on Always ask or Blocked. In the unified Claude experience, the switch to turn off is Allow "Always allow" for connector tools, under Organization settings > Capabilities.